**Does the key apply the moment I click save?**

*Our production workspace on Claude Platform has handled requests for months. If I attach our Azure Key Vault key this morning, is it active by lunch?*

Don't count on it. On a workspace that already serves traffic, a customer-managed key (the key you hold in your own key management service for Anthropic to encrypt your data with) can take up to a day to take effect. Saving the selection and the key taking effect are separate moments.

That delay is why the key should be attached before a workspace starts serving traffic. For any new workspace, attach the key first and send requests afterward. Remember too that the attachment can't be reversed.